A veterinary appointment service runs on AWS and drafts reminder texts through Amazon Bedrock. The developer is about to paste in the short name seen in Claude API examples, then notices that the current Claude Haiku 4.5 value is a much longer string.

On Amazon Bedrock, the Claude Haiku 5.5 ID depends on the endpoint being called:

| Endpoint | Claude Haiku 4.5 | Claude Haiku 5.5 |
| --- | --- | --- |
| `bedrock-runtime` | `global.anthropic.claude-haiku-4-5-20251001-v1:0` | `global.anthropic.claude-haiku-5-5` |
| `bedrock-mantle` | `anthropic.claude-haiku-4-5` | `anthropic.claude-haiku-5-5` |

This service uses the long string, so it is on `bedrock-runtime` and switches to `global.anthropic.claude-haiku-5-5`. On that endpoint, both models also accept a regional prefix where `global.` stands. AWS's model card for Claude Haiku 5.5 lists the regions in which each Bedrock endpoint serves the model.